The frontmatter of `create-settings-command.md`, an example slash command in Anthropic's plugin-dev toolkit for Claude Code plugins, sets two fields. Frontmatter is the block between `---` lines at the top of the markdown file.

```yaml
---
description: "Create plugin settings file with user preferences"
allowed-tools: ["Write", "AskUserQuestion"]
---
```

The `description` field states what the command does. The `allowed-tools` field lists the two tools that the command uses: AskUserQuestion gathers the user's preferences, and Write creates the settings file.